Whether the rating was maintained, raised or lowered, and whether the price target moved, appears at the very top of the earnings update. A changed target is written as old → new, and an unchanged one as `MAINTAIN $XXX`. The same block gives the share price with its as-of date, the report's current date, the quarter and year, and the company name with its ticker. That block is the page 1 header defined in `report-structure.md`, from the earnings-analysis skill in Anthropic's anthropics/financial-services repository.